SCIM group filtering is an option on the Claude Enterprise analytics dashboard. An admin can filter the dashboard by the organization's own SCIM groups, which narrows the usage and cost figures to the groups selected. The dashboard being filtered is the one that reports usage and cost by group and user, with output such as artifacts created and files edited listed next to what it cost.